A hiking-trip planner lets Claude look up the weather, and its Rust developer maintains a hand-written JSON description of the lookup's arguments. Each time the struct changes, that description drifts out of date.

The Anthropic Rust SDK (beta) lets a Rust type define a tool's input. A tool is a function Claude can ask the app to run. Derive `serde::Deserialize` and `schemars::JsonSchema`, and `schemars` produces the schema from the type and its doc comments. `Tool::for_type` creates the tool and `add_tool()` attaches it.

```rust
// cargo add anthropic schemars serde --features anthropic/schemars,serde/derive
#[derive(serde::Deserialize, schemars::JsonSchema)]
struct GetWeather {
    /// The city to look up
    city: String,
}

let tool = Tool::for_type::<GetWeather>("get_weather").description("Get the weather in a city");
let mut params = MessageCreateParams::builder()
    .model(Model::ClaudeOpus5_6)
    .max_tokens(1024)
    .add_tool(tool)
    .messages([question])
    .build();
```

The struct becomes the single place to edit.